**Telling Claude which known item a photo shows**

When you need to find out which of several known items appears in a photo, give Claude pictures of those items in the same Messages API prompt as the photo. Claude draws on what the extra images show when it answers about the photo; for instance, it can name the type of pant someone is wearing after seeing examples of different pants. The Claude Cookbook's vision notebook of May 8, 2024 demonstrates this with `claude-opus-5-5` in its code and calls it object identification from examples.